# Worked example: reading a compaction entry

Suppose an agent built on the Claude beta Messages API runs a long server-side tool use loop with the default compaction trigger. Compaction is a server-side request that summarizes the context being closed. The default trigger is based on input tokens and is set at 150,000 tokens unless configured otherwise.

The response's `usage.iterations` list, which reports tokens per iteration, ends like this (illustrative, in order):

1. Several `message` entries, with the context growing to roughly 200k tokens.
2. One `compaction` entry reporting a few thousand tokens.

**Did the compaction close only a few thousand tokens of context?** No. The entry measures the token usage of the compaction operation itself, and it does not measure the context that was compacted away. A few thousand tokens reported for a closed context of ~200k tokens is a possible outcome.

**How large was the closed context at minimum?** With an input-token trigger in effect, every `compaction` entry closes a context that had reached at least the threshold, which is 150,000 tokens here. The context may be larger than the threshold by the final iteration's output and tool results, so a size above 150,000 is consistent with the default.

**Which entry gives the context window size?** The last `message` entry does. The `compaction` entry comes last in this example, yet the size should not be derived from it.

**Are the compaction tokens part of the totals?** They are not. The top-level `usage` fields exclude the tokens of a `compaction` entry, so those few thousand tokens are visible in `usage.iterations` and are missing from the top-level counts.